`Error: Input contained only whitespace. Provide a prompt with text through stdin or as a prompt argument when using --print` is how `claude -p` exits when its prompt argument or piped stdin holds nothing but spaces, tabs, or newlines. Claude Code's non-interactive mode refuses such a prompt itself, since the API rejects messages with no visible text. Include visible text in the prompt. A script that builds it from a variable or file should confirm that the variable or file isn't empty before calling Claude Code.